Amazon Bedrock is the route through which AppFolio, a real estate software company, chose to implement Claude. In Anthropic's case study, Chief Scientist Christfried Focke named security and the ability to test models quickly as reasons for the choice. He said: "Amazon Bedrock lets us test new models the day they're released. It's become an essential part of our development process."